Recipe editors at a food magazine want their newest drafts at the top of the list in their assistant. Paulo, who maintains their Model Context Protocol (MCP) server, has been appending text like "edited Jan 12, 3pm" to each description, which is awkward for software to sort.

The `lastModified` annotation in MCP specification 2026-07-28 gives that date a proper home. It indicates when the resource was last modified, written as an ISO 8601 formatted timestamp:

```json
"annotations": { "lastModified": "2025-01-12T15:00:58Z" }
```

Paulo removes the hand-written dates from the descriptions and sets this value on each draft. Clients can use the timestamp to display modification times or to sort resources by recency. The annotation is optional and serves as a hint to the client.